**Postmortem: a bad tool example that the Claude API did not reject**

**Background.** An order-support team gave Claude Opus 5.6 a user-defined tool through the Messages API. Order IDs are format-sensitive, which is one of the cases where `input_examples` (an optional array of sample input objects) is particularly useful; nested objects and optional parameters are the others. The array sits in the tool definition beside `name`, `description` and `input_schema`:

```json
{
  "name": "get_order_info",
  "description": "Looks up one order by ID and returns its status. Use it when the user asks where an order is. It does not change the order.",
  "input_schema": {
    "type": "object",
    "properties": {
      "order_id": {
        "type": "string",
        "pattern": "^ORD-[0-9]{6}$",
        "description": "The order ID, e.g. ORD-104233"
      }
    },
    "required": ["order_id"]
  },
  "input_examples": [
    {"order_id": "ORD-104233"},
    {"order_id": "104233"}
  ]
}
```

**What went wrong.** The second example lacks the `ORD-` prefix and breaks the schema, although every example must be valid under `input_schema`. The request still succeeded.

**Why nothing failed.** The team had assumed that the API would always catch such a mistake. An invalid example usually does produce a 400 error, but in some cases the check is skipped, and a schema containing a `pattern` is one such case. The invalid example then reaches Claude.

**Why it mattered.** The API places examples in the prompt with the tool schema as models of well-formed calls, including which formats to use. Here one of those models showed an ID format that the schema forbids.

**Fix.** The team changed the second example to `{"order_id": "ORD-550917"}` and added a build step that checks each example against its `input_schema` before any request is sent.